**Enterprise Frontier Safeguards**

Enterprise Frontier Safeguards is a Messages API feature that provides Zero Data Retention (ZDR) for eligible organizations that use Claude's most capable models. Sealed Safety Data, meaning the encrypted copies of the organization's prompts and responses, is written to storage that the organization owns. Anthropic Human Review is always off. The organization's own team therefore reviews the flagged cases that automated safety monitoring finds.